**Q: What's `append_messages` for when I tweak tool results in Python? Why pass both the message and the response?**

That call tells the Claude Python SDK's tool runner (beta) to use your edited version, so it doesn't append the original. When `message.stop_reason == "tool_use"`, `runner.generate_tool_call_response()` returns a dict shaped `{"role": "user", "content": [...]}`. Change its blocks, then append Claude's message together with the modified response.

```python
for message in runner:
    tool_response = None
    if message.stop_reason == "tool_use":
        tool_response = runner.generate_tool_call_response()

    if tool_response is not None:
        for block in tool_response["content"]:
            if block["type"] == "tool_result":
                block["cache_control"] = {"type": "ephemeral"}
        runner.append_messages(message, tool_response)
```

This example adds `cache_control` to each `tool_result` block, which enables prompt caching on the tool's output. The `runner` comes from `client.beta.messages.tool_runner(...)`.